**Fewer accidental thinking toggles in Claude Code**

Pressing Tab could switch thinking in Claude Code by accident, so the December 17, 2025 release reassigned the toggle to a different key combination, Alt+T. Users working in git repositories also saw file suggestions appear roughly three times as fast when typing an @ mention. Both changes belonged to version 2.0.72.